Connections to MCP servers in Claude Managed Agents (beta) originate from Anthropic's servers. The recommended way to permit a server that you run or trust is to add its host to the `limited` environment's `allowed_hosts`, accepting that sandbox code gains access to that host too. With this approach the MCP switch remains at its default of off. The switch, which itself exposes no host to sandbox code, is `allow_mcp_servers` (Java `allowMcpServers`, PHP `allowMCPServers`, C# `AllowMcpServers`, Go `AllowMCPServers`).